A landscaping company's office manager is about to let Claude keep the firm's customer records up to date, and she wants to know first where it is most likely to leave a mess. Anthropic's small-business plugin, in the anthropics/knowledge-work-plugins repository on GitHub, answers this in the gotchas reference of its `crm-autopilot` skill, at `small-business/skills/crm-autopilot/reference/gotchas.md`.

The file lists the edge cases where the skill is most likely to produce bad CRM (customer relationship management) data. Each entry explains why the case matters and then shows a Good / Bad pair: an example of the wrong behavior beside an example of the right one. The cases are duplicate contacts caused by letter case, full email threads pasted as activity bodies, auto-created deals, an empty HubSpot portal, deal stage changes based on email wording, and overwritten next steps.